**Q: Our Claude Enterprise usage dashboard filters on `chat` and `cowork`, and the numbers dipped recently. We use the Claude Science plugin a lot. Related?**

It could be. For Claude Enterprise organizations, some Claude Science plugin use now counts under the `science` product instead of `chat`, `cowork`, or `chat_cowork_unified`. The change, announced December 18, 2026, applies to the Usage and Cost Analytics API and to the usage and cost reports of the Claude Enterprise Analytics API.

If your product filter lists any of those three values, add `science`. That value also covers the Claude Science app, so it includes more than the reclassified plugin use. Earlier usage doesn't move and stays under the product where it was first counted.